## Asking Claude to send a file's bytes

After Claude's first tool call describes a file, the connector's MCP server has to say where the bytes should go. Every file whose `size` exceeds 0 and that has no `data` (the field for bytes in the call itself) gets one upload target in the result's `_meta`:

```json
"_meta": { "io.modelcontextprotocol/files": { "uploads": [ { "fileId": "file-1", "url": "https://upload.example.com/u/01JD3V7K2M?sig=...", "headers": { "Content-Type": "application/pdf" }, "credentials": "omit" } ] } }
```

The result also needs `"resultType": "input_required"` and a `requestState`. A response with this shape, returned to the first `tools/call`, is called an upload request in the experimental `io.modelcontextprotocol/files` extension.